Whether a custom command reaches everyone in a Zoom Video SDK Web session or a single person depends on one optional argument. Leaving out the user ID broadcasts to the whole session, and supplying it targets that participant. The method in both cases is `send` on the command client that `client.getCommandClient()` returns. The Zoom plugin's example in Anthropic's knowledge-work-plugins repository wraps the targeted form like this:

```javascript
function sendCommandToUser(cmdClient, userId, type, data) {
    const message = JSON.stringify({ type, data });
    cmdClient.send(message, userId);
}
```